Switching to a different browser partway through linking a cloud account means the Verification Portal's saved attempt won't be there, since Anthropic's portal keeps it in one browser only. Saving begins at a specific moment: after the setup that grants verification access has finished in the cloud and you click **I've granted access**.